Unstructured Transform, a plugin in the Claude marketplace that turns real-world documents into structured, AI-ready data, provides six tools:

- `check_job_status`
- `get_job_results`
- `request_file_upload_url`
- `start_extraction_job`
- `start_transform_job`
- `suggest_extraction_schema_for_file`

The plugin takes work as an asynchronous job and delivers results out of band through a short-lived download link. It requires a free Unstructured account.